Mei-Lin changed only one skill file in her accounting department's Claude Plugin, so she plans to upload that file by itself. A teammate also suggests giving the Plugin a catchier `name` in the same release.

Neither plan fits Create Plugin Version, the Claude Plugins API endpoint `POST /v1/organizations/plugins/{plugin_id}/versions`, which Claude Enterprise organizations use to add a version. The uploaded files must include the Plugin's manifest, located at `.claude-plugin/plugin.json`. The `name` in that manifest must also equal the existing Plugin's `name`, so a version upload cannot carry a different one.

She leaves `name` as it is and sends the version's files with the manifest among them, giving each part its path within the Plugin:

```bash
-F 'files[]=@plugin.json;filename=.claude-plugin/plugin.json' \
-F 'files[]=@SKILL.md;filename=skills/review-pr/SKILL.md'
```